Pointing `ANTHROPIC_BASE_URL` at an Anthropic-compatible gateway doesn't by itself populate Claude Code's `/model` picker from that gateway, because model discovery is off by default. To list what the gateway's `/v1/models` endpoint returns, set `CLAUDE_CODE_ENABLE_GATEWAY_MODEL_DISCOVERY` to `1`. If the session has been given an `availableModels` allowlist, the discovered entries pass through that filter.

```json
{
  "env": {
    "CLAUDE_CODE_ENABLE_GATEWAY_MODEL_DISCOVERY": "1"
  }
}
```